**Recording which assertions an Agent Skill run passed**

After an Agent Skill eval run is graded, each assertion (a verifiable statement about the output) needs a record of its wording, its verdict and its proof. One record looks like this:

```json
{
  "text": "Both axes are labeled",
  "passed": false,
  "evidence": "Y-axis is labeled 'Revenue ($)' but X-axis has no label"
}
```

The totals for the run, here three passes out of four, are stored in a separate object:

```json
"summary": { "passed": 3, "failed": 1, "total": 4, "pass_rate": 0.75 }
```

The records form the `assertion_results` array, and both that array and `summary` are saved in the run's `grading.json`.